# Anatomy of a Browser Tool Call in the Claude API Beta Messages Reference

The beta Messages reference of the Claude API describes each action of its browser toolset as a tool use block, and these blocks share one layout. The `type` field is `"tool_use"`. The `id` is a string that matches the pattern `^[a-zA-Z0-9_-]+$`, so it consists of one or more letters, digits, underscores or hyphens. The `name` field gives the action, such as `file_upload`, `find`, `form_input` or `get_page_text`, while `toolset_name` is `"browser"`. The `input` object carries the arguments, and its shape depends on the action.

The `get_page_text` action makes a compact illustration because its input, `BetaBrowserGetPageTextInput`, has a single field, an optional `tab_id`. The action returns the visible text of the page as plain text and prioritizes article content, which suits it to articles, documentation and other text-heavy pages. A block for it, with an illustrative `id` and no `tab_id`, looks like this:

```json
{
  "type": "tool_use",
  "id": "example_call_1",
  "name": "get_page_text",
  "toolset_name": "browser",
  "input": {}
}
```

One more field may appear. The optional `caller`, of type `BetaToolUseCaller`, records which party invoked the tool call: the model directly, or a server tool acting on the model's behalf.

Separate from the tool use blocks, the reference defines config override objects for individual browser actions. `BetaBrowserGetPageTextConfig` holds the overrides for `get_page_text`, `BetaBrowserFindConfig` holds those for `find`, and `BetaBrowserFormInputConfig` holds those for `form_input`.